# How to log todo activity in the Python Claude Agent SDK

In a Claude Agent SDK session that has the Task tools, Claude records its todo list through `TaskCreate` and `TaskUpdate` calls, which appear as `tool_use` blocks in assistant messages. A short Python script can print each one.

1. Import `query`, `ClaudeAgentOptions`, `AssistantMessage` and `ToolUseBlock` from `claude_agent_sdk`.
2. Opt the session in. From Claude Code v2.1.268, the Task tools are provided by default only on Claude Opus 4.7, Claude Sonnet 4.6, Claude Haiku 4.5 and earlier models. Setting `CLAUDE_CODE_ENABLE_TODO_TOOLS` to `"1"` in `env` keeps them on other models.
3. Iterate with `async for`, skipping anything that is not an `AssistantMessage` and any block that is not a `ToolUseBlock`.
4. Look for the task ID under three keys. The stream carries the key names exactly as the model emitted them, so `taskId` may arrive as `id` or `task_id`.
5. Put the loop inside `try`/`except`. A single-shot `query()` raises after it yields an error result, for example when the turn limit is reached.

```python
import asyncio

from claude_agent_sdk import query, ClaudeAgentOptions, AssistantMessage, ToolUseBlock

async def main():
    try:
        async for message in query(
            prompt="Create a static website with a home page, an about page, and a shared stylesheet, and track progress with todos",
            options=ClaudeAgentOptions(max_turns=15, permission_mode="acceptEdits", env={"CLAUDE_CODE_ENABLE_TODO_TOOLS": "1"}),
        ):
            if not isinstance(message, AssistantMessage):
                continue
            for block in message.content:
                if not isinstance(block, ToolUseBlock):
                    continue
                if block.name == "TaskCreate":
                    print(f"+ {block.input.get('subject', '')}")
                elif block.name == "TaskUpdate" and block.input.get("status"):
                    task_id = (
                        block.input.get("taskId")
                        or block.input.get("id")
                        or block.input.get("task_id")
                    )
                    if task_id:
                        print(f"  {task_id} -> {block.input['status']}")
    except Exception as error:
        print(f"Session ended with an error: {error}")

asyncio.run(main())
```

`permission_mode="acceptEdits"` auto-approves the file edits that the prompt leads to, and `max_turns=15` caps the run. Each `+` line shows a new task's `subject` without its ID, so this log cannot match an update to the task it changes.